A climbing gym's front-desk agent can look up class times, extend a membership or refund a day pass through functions the gym wrote. The first script runs whatever the agent asks for, which is too loose for refunds.

Claude Managed Agents marks each such request with a verdict. A call to a custom tool, meaning a function in the developer's own code, arrives as an `agent.custom_tool_use` event, and its `evaluated_permission` field sets the client's next move:

- `"allow"`: run the function and send a `user.custom_tool_result`.
- `"ask"`: send a `user.tool_confirmation`, and run the function only if it was approved.
- Deny: send nothing, because the server answers a denied call itself.

In TypeScript this becomes a `switch (event.evaluated_permission)` with only two cases, `"allow"` and `"ask"`. Version 1.19.0 of `@anthropic-ai/sdk` is the first with permission policies on custom tools.